Whether Claude Design work is protected by a Claude Enterprise organization's own key depends on where it lives. Data from the retired standalone app at claude.ai/design might fall outside that key. Design content in a conversation or the **Artifacts** tab counts as artifact content, as do Claude Slides, Claude Docs, Claude Data, Claude Motion, Claude Sheets, Claude Whiteboards and design systems (beta). Artifact content in those two places is encrypted by the organization's customer-managed encryption key (CMEK).